Watching another team go through a change is one way to prepare for leading it. Learners who want to guide their own organization toward multiplayer AI, where humans and agents work as a team, can follow a team making that move from single-player AI, where AI acts as a task assistant. Claude Academy offers this view of the shift in its short course "Building Effective Human Agent Teams (Beta)".